**Adding a key inside an object, not at the top level**

*Terse one: Anthropic Go SDK, request body has a `data` object, I need `last_name` inside it, and the params struct has no such field.*

Pass `option.WithJSONSet()` as a request option with two arguments, a path and a value:

```go
option.WithJSONSet("data.last_name", "Doe")
```

That sets `last_name` to `"Doe"` under the body's `data` object. The first argument is an sjson path, the path syntax of the Go library at github.com/tidwall/sjson, and it lets you address a nested location in the JSON body. The names `data` and `last_name` are only illustrative, so substitute the object and key your Claude API request needs. This option affects the JSON body only; an undocumented query-string parameter goes through `option.WithQuery()`.